**Q: The effort error on the Claude API tells me to "enable thinking". So I send `"enabled"`, right?**

No. Claude models that limit `output_config.effort` while thinking is off reject `thinking: {"type": "enabled"}`. These models raise two effort errors, one for `xhigh` or `max` and one for changing effort mid-conversation, and the same choices resolve both.

If you need higher effort, or want to alter it from turn to turn, remove the `thinking` field (`Thinking` in the C# and Go SDKs) or ask for adaptive thinking:

```json
"thinking": {"type": "adaptive"}
```

If thinking has to remain off, through `"disabled"` or `"between_tools"`, choose one effort level no higher than `high` and keep it for the whole conversation.